# Questions and answers: guardrails and traces for Claude agents on Google Cloud

These answers follow the description of "Claude on Google Cloud: Monitoring and Securing Agents at Scale", a webinar from Anthropic and Google Cloud.

**What is used to build the agents?**
The session builds Claude agents with Anthropic's Claude Agent SDK. That is the first step of the production approach it covers. The other two are applying guardrails at every tool call and sending traces and audit events into Google Cloud Observability.

**Where is policy enforced?**
Policy is enforced on every tool call. The description says that the Claude Agent SDK has hooks and permission layers, and that these let developers enforce policy on each call an agent makes to a tool.

**Which runtime threats does the session address, and with what?**
It names prompt injection, tool poisoning and data leakage. The tool it presents for them is Model Armor, which the description says is designed to detect and block all three at runtime.

**What record of agent activity is produced?**
The Claude Agent SDK emits two kinds of output, according to the description: OpenTelemetry traces and audit events.

**Where does that record go?**
Both kinds of output are emitted into Google Cloud Observability.

**How do the roles of the SDK and Model Armor differ?**
In the webinar's description, the Claude Agent SDK is tied to building agents, enforcing policy at tool calls and emitting traces and audit events. Model Armor is tied to runtime detection and blocking of prompt injection, tool poisoning and data leakage.